# Code Review: OAuth Metadata for a Claude Connector

A pull request adds discovery documents for a remote MCP server that users will enter in Claude as `https://mcp.example.com/mcp`. The first file is the protected resource metadata, the JSON document that Claude reads to find the authorization server:

```json
{
  "resource": "https://mcp.example.com",
  "authorization_servers": [
    "https://legacy-auth.example.com",
    "https://auth.example.com"
  ]
}
```

**Comment 1, `resource`.** The path is missing. This field has to be identical to the URL that the user types into Claude, and that includes any path component, so `/mcp` belongs at the end.

**Comment 2, `authorization_servers`.** The description says `https://auth.example.com` is the primary issuer and the legacy host is kept for older clients. In this order, Claude would go to the legacy host. Claude takes the first issuer URL in the list and never falls back to a later one, so the primary issuer must lead.

Suggested version:

```json
{
  "resource": "https://mcp.example.com/mcp",
  "authorization_servers": [
    "https://auth.example.com",
    "https://legacy-auth.example.com"
  ]
}
```

**Comment 3, authorization server metadata.** The second file, served by `auth.example.com`, says nothing about PKCE, the mechanism that protects the authorization code with a code challenge. The MCP authorization spec requires the authorization server to advertise its S256 support, which lets spec-compliant clients confirm it before they begin the flow. Add this entry to that server's metadata, not to the protected resource metadata above:

```json
"code_challenge_methods_supported": ["S256"]
```

Approval is held until all three changes are in.